The source-management skill in Anthropic's Enterprise Search plugin treats questions of the form "What did we decide..." as decision queries and ranks five sources for them. Chat is first, as the place where decisions happen. Email is second, for decision confirmations and announcements. Cloud storage follows with meeting notes and decision logs. The wiki is fourth and the task tracker fifth, for decisions documented or captured there. The order weights results and does not skip sources.